An admin script that prints `"75000"` as seventy-five thousand dollars has misread a Claude Enterprise spend limit by a factor of 100, since for an organization billed in USD that string means $750.00. The correct handling is decimal parsing followed by division by 100, staying away from binary floating-point when the values are large. This applies to every monetary value in the Spend Limits API, because each one is a string expressed in minor units of the organization's billing currency, and for USD those units are cents.